**How to add the Unthread plugin to Claude and match its tools to a task**

1. Open the Claude marketplace's plugins section and go to the Unthread page at claude.com/marketplace/plugins/unthread. The tagline "Manage and automate your support tickets" identifies it.

2. Choose "Add to Claude". The link opens in a new tab.

3. Learn the six tools that Unthread gives Claude. A tool is a named function that the plugin makes available:

```
get_current_user
list_conversations
get_conversation_by_id
get_time_series_analytics
list_custom_fields
get_custom_field
```

4. Decide which kind of support work you want to do. The Unthread listing says that, directly from Claude, you can search conversations, monitor SLAs (service level agreements) and analyze support metrics.

5. Use the tool names as a guide to what each one concerns. Two names mention conversations: list_conversations and get_conversation_by_id, which line up with the listing's claim about searching conversations. One mentions analytics: get_time_series_analytics, where a time series is a set of values ordered over time, and it lines up with the claim about analyzing support metrics. Two mention custom fields: list_custom_fields and get_custom_field. The remaining tool, get_current_user, refers to the current user.

The Unthread page in the marketplace gives these six tools by name only. The groupings in step 5 therefore come from reading the names, and the page does not say which tool serves SLA monitoring.